**Reference material available to Claude for Sanity work**

Rules, a migration guide and documentation are the subjects of four tools among the 24 on one Claude marketplace listing. For rules there are `list_sanity_rules` and `get_sanity_rules`; for migration, `migration_guide`; and for docs, `read_docs`. These guidance-oriented tools belong to the Sanity connector, which lets users create, query and manage structured content in Sanity directly from Claude.